Request unions in the Anthropic Go SDK are structs with one field per variant. Each variant field has a name starting with `Of` and the tag `json:",omitzero,inline"`. At most one of them may be non-zero, and the SDK serializes that one. `param.IsOmitted()` tells you whether a particular variant field is set. The illustrative type below has a cat variant and a dog variant:

```go
type AnimalUnionParam struct {
	OfCat *Cat `json:",omitzero,inline"`
	OfDog *Dog `json:",omitzero,inline"`
}
```